**I finished the Claude Cowork intro course, but my basics feel shaky. I'm unsure how to write prompts or judge what comes back. What should I study?**

Take "AI Fluency: Framework & Foundations." It is one of the learning paths that the Claude Academy course "Introduction to Claude Cowork" recommends for going deeper, and it teaches the foundations of working effectively with AI.

It covers three areas:

- prompting
- evaluating output
- knowing when AI is the right tool and when it isn't

The first two match the gaps that you describe. If you later want a survey of what generative AI tools can do, the Cowork course points to a separate path, "AI Capabilities and Limitations."